**Q: My litigation-legal profile is sitting in the old plugin cache folder. Will the cold-start interview pick it up, or is that work lost?**

It can be carried forward. The `cold-start-interview` skill in the litigation-legal plugin (anthropics/claude-for-legal) includes a migration step that looks at the old cache path:

```
~/.claude/plugins/cache/claude-for-legal/litigation-legal/*/CLAUDE.md
```

Two conditions apply. The CLAUDE.md there must be populated, meaning it has no `[PLACEHOLDER]` markers, and there must be none at the config path, `~/.claude/plugins/config/claude-for-legal/litigation-legal/CLAUDE.md`. When both hold, the skill tells Claude to copy the file to the config path and show you what was migrated.